After a trade show, a caterer named Lucia has forty names typed into a messy note. She has no HubSpot account, and she assumes that getting them ranked by who deserves a call is out of reach.

The lead-triage skill in Anthropic's Small Business plugin works without HubSpot. The owner pastes or uploads the lead list, and a CSV export or even a rough list works. Scoring and talking points run the same. The difference is in delivery: the ranked call list comes back as chat plus a file instead of being written to the CRM.

This path also applies when HubSpot is not installed, not connected, or erroring. In those cases the skill tells Claude not to stop, to say so plainly, and to ask for a CSV export or a rough pasted list. Lucia can paste her note into the conversation and have it scored.